Google Cloud (Anthropic managed) exposes the beta Download Skill Version Content endpoint through `claude.googleapis.com`. The URL names the project and the workspace, uses the `global` location, and places the skill path after `/invoke`. A gcloud access token authenticates the call, and the result is the skill version's zip archive.

```bash
curl https://claude.googleapis.com/v1/projects/$ANTHROPIC_GOOGLE_CLOUD_PROJECT/locations/global/workspaces/$ANTHROPIC_GOOGLE_CLOUD_WORKSPACE_ID/invoke/v1/skills/$SKILL_ID/versions/$VERSION/content \
    -H 'anthropic-version: 2026-10-21' \
    -H "Authorization: Bearer $(gcloud auth application-default print-access-token)"
```